**Why start the shell for Claude's bash tool through `/usr/bin/env` when launching `/bin/bash` directly is simpler?**

Going through `env` strips credentials from the shell's environment. With the bash tool, your application runs the commands that Claude requests, and those commands inherit the session's environment variables. Passing `-u <key>` to `/usr/bin/env` unsets a variable before `/bin/bash` starts. Anthropic's Python session example does this for three variables, `ANTHROPIC_API_KEY`, `ANTHROPIC_AUTH_TOKEN` and `ANTHROPIC_IDENTITY_TOKEN`, so Claude's commands don't inherit the API key and tokens:

```python
keys = ["ANTHROPIC_API_KEY", "ANTHROPIC_AUTH_TOKEN", "ANTHROPIC_IDENTITY_TOKEN"]
unset = [arg for key in keys for arg in ("-u", key)]
process = subprocess.Popen(
    ["/usr/bin/env", *unset, "/bin/bash"],
    stdin=subprocess.PIPE,
    stdout=subprocess.PIPE,
    stderr=subprocess.STDOUT,
    start_new_session=True,
    text=True,
)
```